An engineer inherits an invoice-matching agent and is asked to move it to Claude Opus 5.6. The previous owner tuned it, but left no notes. Sending only the new model ID seems harmless, yet it would discard that tuning.

In Claude Managed Agents (beta), the agent's `model` field can hold settings beside the ID: `effort`, `speed` and `inference_geo`. An update to a new model replaces the whole `model` value, so every omitted setting is reset. Retrieve the agent first to see its current settings, then send the ones to keep. In Python:

```python
updated_agent = client.beta.agents.update(
    agent.id,
    version=agent.version,
    model={
        "id": "claude-opus-5-6",
        "effort": "medium",
        "inference_geo": "us",
    },
)

print(updated_agent.model)
```

Choose the effort level afresh, starting from the new model's recommended level. A setting that the new model doesn't support produces a 400 error and leaves the agent unchanged.